The branding guidelines for Claude Managed Agents (beta) address partners who integrate the feature into their own products. They make Claude branding optional, so a partner can ship without using it. The rules take effect when a product does reference Claude. From that point the partner follows Anthropic's lists of allowed names, such as "Claude Agent", and disallowed names, such as "Claude Code".